A data analyst at an online furniture retailer has used Claude to look at his team's tests and feature switches. Now he needs to work with saved groups of users and with the team's reporting views. Scanning the names of the tools Claude has, he sees none named for either one and wonders whether they are out of reach.

The Statsig connector for Claude goes further than flags, experiments, dynamic configs, and metrics. It lets users discover additional supported operations for dashboards, layers, segments, Parameter Stores, and other Statsig products. Its tool list includes one named `discover_tools`.

He can ask Claude to discover which operations are supported for segments and dashboards. The answer may differ from what a colleague on another project sees, because the available tools depend on the user's access and project configuration.